A prompt one hundred times larger is billed for one hundred times as many input tokens, with no change in the rate per token: a 900k-token request pays the rate that a 9k-token request pays. That holds for Claude Mythos Preview and for Claude 4.6 and later models, which include the entire 1M token context window at standard pricing. One model in that range behaves differently. Claude Haiku 5.5 is priced by prompt length and moves to higher prices above 100,000 tokens.